Before a project can install version 1.x of the `anthropic` Python SDK, its manifests and lockfiles must stop holding it on 0.x. Two kinds of existing entries need attention. One is the requirement for the SDK itself. The other is a package that 0.x projects may have pinned only to support `DefaultAioHttpClient()`, which is unnecessary for that purpose in 1.x because the aiohttp transport is now built in. The names to search for are `anthropic`, `httpx-aiohttp` and its underscore form `httpx_aiohttp`.

```bash
rg -n -F -e anthropic -e httpx-aiohttp -e httpx_aiohttp pyproject.toml uv.lock
```